**Reducing dropped reasoning one change at a time**

A harness may edit earlier content in several ways that cause `thinking` blocks to be dropped on Claude Mythos 5.2, Claude Haiku 5.5 or another preserved-thinking model, where the Claude API checks reasoning against its originating conversation. With an eval in place, the fixes can proceed in rounds. A single change goes in, the drop count is measured, and the result decides whether the change stays or is rolled back. This way of working is a hill-climb, and the Claude API skill provides the loop as its `hillclimb` subcommand.